**Q: Is Anthropic running anything on security for Claude for Financial Advisors? When is it?**

Yes. Anthropic scheduled a webinar titled "Claude for Financial Advisors: Your Cowork Security and Compliance Questions, Answered" for October 20, 2026, at 9:00 AM PT. The intended audience was wealth management firms whose advisors want to use Claude for Financial Advisors. As the title indicates, the session was built around the security and compliance questions that come up with Cowork, which a firm turns on and connects to its own systems. Dor Fledel of Anthropic's Product team was listed as the featured speaker for the October 20 event.